**The Link account button is missing in this organization ("You have view-only access here"), but it might show up in my other one. Link there now, transfer later?**

Don't do that. You can't move the link afterward, so the cloud account would end up linked to an organization that you didn't intend. With view-only access, Anthropic's Verification Portal shows you no **Link account** button, and changing organizations to find one is the wrong fix.

Stay with the organization that you want, and ask an admin of all the organizations that are linked to yours in the portal to link the AWS account, Google Cloud project, or Azure subscription. Contacting Anthropic support is the other option.